A wine distributor runs on AWS, and its developer wants to set up a tasting-notes agent from definition files using a command-line tool that he installed months ago. Two things need checking before the Claude Managed Agents setup begins.

The first is the version. The `ant apply` setup flow needs the `ant` CLI 2.18.0 or later, so a missing or older copy has to be installed or upgraded:

```sh
ant --version
```

The second is sign-in, which depends on the platform. On Claude Platform on AWS, he sets `AWS_REGION` and `ANTHROPIC_AWS_WORKSPACE_ID` in place of running `ant auth login`. A colleague working with Claude Models on Google Cloud (Anthropic managed) would use the latest `ant` and follow that platform's own setup, which likewise takes the place of `ant auth login`.